**Q: What does the SDK's message thread helper handle for async tool results, and what's left for my code?**

The helper covers replay. When it replays a conversation on a message thread (a Messages API beta), it resends async running results and late results just as you originally sent them.

Resending after a failed call is your job. If a call to the helper fails before a response starts, and an API error counts as such a failure, the helper drops the messages you passed to that call. They won't go out on their own with your next call. Hold on to those messages until the response begins, and pass them again after a failure. Otherwise a late result handed to the failed call doesn't reach Claude.